The employment-legal plugin's `cold-start-interview` skill, in Anthropic's claude-for-legal repository, mines the recent employment documents a user supplies at setup. Claude extracts what got checked on terminations, what high-risk flags look like in practice, the offer letter format and standard restrictive covenant language, the severance agreement format, and any patterns in what the team actually approves versus what its policies say. The findings feed `/termination-review` and `/hiring-review`, which draw house format, severance posture and high-risk patterns from real documents rather than a generic template.